A low number on a Claude Enterprise analytics dashboard can mean that few members have taken up Claude, or that those who have do not rely on it much. Sorting out which of these the number measures tells an admin where to investigate. Signals about how many members use Claude, such as active members by group, are called breadth signals. Signals about reliance, such as chats per active member, are called depth signals.